**How to edit a `multiagent_20261001` block with `agents.update()`**

On a Claude Managed Agents agent (beta), the `multiagent` block of type `multiagent_20261001` holds the multiagent settings, including the `workflows` member that controls dynamic workflows. What an update does to the stored block depends on what you send, so work through these steps in order.

1. **Decide whether to send `multiagent` at all.** If the update leaves it out, the whole stored block is kept. That suits an update that only changes the system prompt.
2. **Compare the block's type with the stored type.** Sending a different type replaces the entire block. Sending `multiagent_20261001` to an agent that already has that type triggers a merge, which proceeds level by level.
3. **Put a `type` on every object.** The block needs one, and so does each object nested in it.
4. **Omit the keys that you want to leave alone.** In a merge, an omitted key keeps its stored value.
5. **Use `null` only to reset.** A key sent as `null` returns to its default, along with every key inside it.
6. **Send lists in full.** A `predefined_agents` list overwrites the stored list. To add a third agent to a list of two, send all three.
7. **Check each member's type.** A member whose `type` differs from the stored one, such as `enabled` in place of `disabled`, is replaced whole instead of merged. Include its `inline_agents` and `predefined_agents` in the same update.

As an example, this body resets `workflows` and everything inside it to defaults while leaving the block's other keys as stored:

```json
{
  "multiagent": {
    "type": "multiagent_20261001",
    "workflows": null
  }
}
```